**Q: Looping over `client.messages.create` one PDF at a time was fine for my prototype. What does Claude offer once the volume gets serious?**

Switch to the Message Batches API, which processes many PDFs in one request. In the Python SDK the call is `client.messages.batches.create`, and it takes a `requests` list in which each entry has a `custom_id` and a `params` object containing `model`, `max_tokens` and `messages`. The main change for your code is timing. Batches process asynchronously, so Claude's answers aren't read from the create call the way they are from a regular Messages API call. Your application submits the batch, checks its progress, and retrieves the results once processing ends. Plan for submission and collection as two separate steps.